**Self-hosted runner: what changed for `--use-anthropic-git-proxy` in Claude Code 2.1.267?**

Two things changed for that option. First, `--use-anthropic-git-proxy` is reported to the server when the self-hosted runner registers. Second, a warning is printed for sessions that still clone through the legacy git proxy.

The warning is issued per session, so each session that goes on cloning through the legacy git proxy produces one. If you update Claude Code's self-hosted runner to 2.1.267 and see the message several times, each occurrence corresponds to a session that is still taking the legacy route for its clone.